**Q: What does Claude actually do with my message after I send it? I'm using it through Amazon Bedrock and trying to understand prompt caching.**

Claude handles a request in four steps, in this order:

1. It tokenizes the prompt, splitting your input into units called tokens.
2. It creates embeddings for each token.
3. It adds context based on the surrounding text.
4. It generates the output text.

If you send "Summarize this long text:" followed by a document, all four steps run before the summary is complete. This sequence matters for prompt caching, the feature that reuses work from earlier requests, because the work it stores comes from steps one through three.